**`ErrorCode()`, `error_code()`, `errorCode()` and `error_code`**

`apierr.ErrorCode()` in the Claude API Go SDK returns an error's code, the value that names one cause within an error type. You compare it with a per-code constant:

```go
if apierr.ErrorCode() == anthropic.ErrorCodeEnforcedSpendLimitReached {
	// monthly spend cap
}
```

Here `apierr` is a `*anthropic.Error`. Rust's `error.error_code()` is compared with a value like `Some(&ErrorCode::EnforcedSpendLimitReached)`. Java's `errorCode()` returns an `Optional`, as its `type()` does. Ruby's `error_code` is a symbol, and so is its `type`.